# Reading a tool's reply: a decision guide

A tool built on the examples in Anthropic's Python MCP (Model Context Protocol) server guide, part of the mcp-builder skill in anthropics/skills, tells its caller what happened. The signal arrives in the docstring, in pagination fields or in an error string.

**Before calling, check that it is the right tool.** The guide's sample `search_users` docstring has "Use when" lines, such as "Search for John's account" mapped to `query="john"`. Its "Don't use when" lines name the sibling tool to use instead, such as `example_create_user` for creating a user. The docstring also says that the Pydantic model handles input validation errors, and it lists the messages for rate limiting (429), an invalid API key (401) and no results.

**If the reply is a JSON page, decide whether to continue.** The guide's list tool returns `total`, `count`, `offset`, `items`, `has_more` and `next_offset` through `json.dumps(response, indent=2)`. When `total > offset + len(items)`, `has_more` is true and `next_offset` holds `offset + len(items)`, the offset for the next call. Otherwise `next_offset` is `None` and no results remain.

**If the reply starts with "Error:", find the cause.** The guide's example helper `_handle_api_error` produces these strings:

| Cause | Message |
|---|---|
| `httpx.HTTPStatusError`, 404 | "Error: Resource not found. Please check the ID is correct." |
| `httpx.HTTPStatusError`, 403 | "Error: Permission denied. You don't have access to this resource." |
| `httpx.HTTPStatusError`, 429 | "Error: Rate limit exceeded. Please wait before making more requests." |
| `httpx.HTTPStatusError`, any other status | "Error: API request failed with status" plus the code |
| `httpx.TimeoutException` | "Error: Request timed out. Please try again." |
| Any other exception | "Error: Unexpected error occurred:" plus `type(e).__name__` |

A timeout message invites a retry, a 429 message asks for a wait, and a 404 message asks for the ID to be checked.